**What do the four Ds stand for? A classmate keeps mentioning them from a Claude Academy student course.**

They are Delegation, Description, Discernment and Diligence. The Claude Academy course AI Fluency for Students applies all four to learning in its lesson "AI as a learning partner". Delegation covers staying aware of what you are trying to learn and choosing AI systems designed for education. Description is steering the AI to behave as a tutor or coach instead of an answer-giver. Discernment asks you to judge honestly whether you are really learning. Diligence means following academic policies and being able to explain and stand behind all your work.